`SKILL.md`, the main file of an Agent Skill, serves as an overview under progressive disclosure, the approach in which Claude reads detailed material only as it is needed. The file points Claude to those detailed materials, much as a table of contents does in an onboarding guide. A PDF Skill's `SKILL.md`, for example, can cover essential operations and direct Claude to `./reference.md` for advanced features.